`php quickstart.php` runs the finished Claude API quickstart for the Anthropic PHP SDK. It is the last step, after the script has been written and the dependencies installed. Those dependencies are two Composer packages requested together in one command: `anthropic-ai/sdk`, which is the SDK itself, and `guzzlehttp/guzzle`, pinned to the constraint `^7`.

```bash
mkdir claude-quickstart && cd claude-quickstart
composer require "anthropic-ai/sdk" "guzzlehttp/guzzle:^7"
php quickstart.php
```